Which key encrypts a Security posture attestation's comment in claude.ai depends on when that written answer was saved. A comment saved once the organization's own key is in effect is encrypted with that key. One saved earlier remains under Anthropic's key, and this includes the possible gap between setting the key up and its taking effect. The attestation's fields are not encrypted with the organization's key at all. These rules describe customer-managed encryption keys (CMEK).